### Counting which instructions get followed

*Is there a name for tallying how often Claude obeys each line of my prompt across eval runs? And does the tally tell me what to delete for savings?*

That tally is an engagement census: for each prompt instruction, you count the runs in which the model actually followed it. It separates dead text, which the model ignores, from obeyed scaffolding, which it acts on. It cannot say what an instruction costs. In one measured cleanup, the census found a forced-reasoning ritual fully ignored and a plan-file instruction obeyed in 17 of 20 runs, yet removing both produced no savings. Use the census to understand behavior, and use a cost measurement on your eval to learn whether an instruction drives spend.